The initiating-coverage skill's valuation reference, in Anthropic's anthropics/financial-services repository, specifies what a precedent transactions analysis (valuation from past M&A prices) collects for each deal: announcement and close dates, acquisition price and structure (cash, stock or mixed), the target's financials at the time, strategic rationale and synergies, and the control premium paid, which is the offer's markup over the pre-announcement stock price. It points to SEC filings (S-4, 8-K, proxy statements), press releases and investor presentations, and M&A databases such as CapIQ, FactSet and Bloomberg.